A consultant wants to prototype relationship mapping for a client without feeding in thousand-page reports and running up token costs. She needs a small test set that still exercises the hard parts. The Claude Cookbook guide "Knowledge graph construction with Claude" shows how to choose one. It fetches six short summaries about the Apollo program from the Wikipedia REST API instead of full articles, which keeps token costs low. The documents overlap on purpose: they mention NASA, the Moon, several astronauts and a launch vehicle, each article naming them slightly differently. That gives entity resolution, the step that merges variant names, real work to do. She should likewise pick a few short documents that share entities. A production pipeline would chunk the full documents, and the extraction logic stays identical.